**Which parts of the product run on the AI model?**

An architect at a media streaming company is reviewing a security tool advertised as powered by Claude. Before she presents it to colleagues, she wants to say exactly where the model is involved.

In Checkmarx, an application security platform listed in the Claude Marketplace, Claude supplies the reasoning behind three named components. The first is Checkmarx Fusion, a hybrid code security engine; its Fusion SAST detection pairs deterministic scanning with Claude's reasoning. The other two are agents. Triage Assist is the prioritization agent, which ranks findings by real-world risk. Remediation Assist is the fix agent, which turns a prioritized vulnerability into a fix ready for review.

Her summary can therefore map Claude to each step: finding vulnerabilities in Fusion, prioritizing them in Triage Assist, and preparing fixes in Remediation Assist.